Enterprise Frontier Safeguards (EFS) is Anthropic's beta Zero Data Retention offering for eligible organizations using Claude's most capable models, and it requires customer-owned storage. A workspace that stops using customer-owned storage therefore leaves EFS. A workspace on Anthropic-managed storage isn't on EFS either, because in that arrangement Anthropic stores encrypted copies of the workspace's prompts and responses.